**If one of my background sessions in Claude Code stops to ask me something, can I answer it right from agent view?**

You can. Agent view, Claude Code's list of all your sessions, has a peek feature: select a session and you see its last turn. When that session is waiting on a decision, you type your answer inline and the session picks back up. You never have to leave agent view to do this, which makes it practical to unblock one agent and move straight on to checking the next one in the list.